**Q: I'm new to this and have been asked to review the security controls for Claude Enterprise. What categories should I be thinking about, and will the tools we already have still be relevant?**

Anthropic's on-demand webinar "Enterprise Readiness: A CISO's Guide to Deploying Claude" groups the controls in Claude Enterprise into what it calls control families, meaning broad categories of controls. It names four that matter:

- identity and access
- data governance
- audit logging
- admin policy

The webinar also covers what's new in these controls. Your existing tools are part of the agenda too, since it addresses how the security tools an organization already runs can plug in.